# Style guide: writing Compliance API query strings

These conventions cover filters sent to the Claude Compliance API. Every rejection described here is a 400 `invalid_request_error`.

**Rule 1: send only names the endpoint defines.** An unrecognized parameter fails the whole request; it is not dropped. The message begins `Unknown query parameter:`, quotes the name and, when the name is nearly right, proposes the defined one.

**Rule 2: join range operators with a dot.** Write `created_at.gte`. The bracket spelling earns `Unknown query parameter: 'created_at[gte]'. Did you mean 'created_at.gte'?` The Safety Cases API is the one exception, and its range filters use brackets, as in `updated_at[gte]`.

**Rule 3: end array filters with `[]`.** The name is `activity_types[]`. When one element is unsupported, the message appends its position: `activity_types[].0: Input is not one of the permitted values.` refers to the element at position 0.

**Rule 4: format timestamps as RFC 3339 with an explicit UTC offset.** Both `2024-03-01T00:00:00Z` and `2024-03-01T00:00:00+00:00` qualify. A `created_at.*` or `updated_at.*` value that cannot be parsed is refused, and the local session list additionally refuses one with no offset (`created_at.gte: Input should have timezone info`).

**Rule 5: keep the upper bound after the lower bound.** On `GET /v1/compliance/apps/sessions/local`, which lists sessions that run on users' machines, `created_at.lt` or `created_at.lte` must be later than `created_at.gte` or `created_at.gt`. Identical values pass only for `created_at.gte` paired with `created_at.lte`. After a rejection, move the upper bound later or leave one bound out.

A request that follows these rules:

```text
GET /v1/compliance/apps/sessions/local?created_at.gte=2024-03-01T00:00:00Z&created_at.lt=2024-03-02T00:00:00Z
```